Tomás is writing a Claude Code mod with a heat map panel, and he runs other mods that open panels too. He wants his drawing in his own panel and nowhere else.

His panel is a pane, which is a sidebar beside the transcript in a wide fullscreen terminal or a framed region above the prompt otherwise. A `ui.render` hook for panes can compare `e.requestId` with the `id` the pane was opened with and pass on everything else:

```javascript
on('ui.render', { component: 'Pane' }, async ($, e, next) => {
  if (e.requestId !== 'heat') return next(e)
  const { Text } = $.ui.resolve(e)
  return Text({ children: ['Heat map goes here'] })
})
```

With that check, the hook draws only in a pane whose `id` is `heat`. Tomás still has to open such a pane, which he does from a command in his mod by calling `$.ui.open({ id: 'heat' })`.